**Q: What changed for the staffing of companies that adopted Advolve's ad platform?**

They needed fewer people for the same operations, according to Anthropic's case study on Advolve. It says client operations that previously required large teams ran efficiently with lean staffs on the platform, and that they maintained human-level performance while doing so. The case study gives no headcount figures for this change, though it describes the transformation for clients as even more dramatic than Advolve's own business growth. Advolve's platform automates the digital customer acquisition process, with Claude acting as the central orchestrator.